An office manager at a small architecture firm does much of her daily work through an AI client. She keeps leaving it to carry out tasks in other apps, and she wants to know whether those tasks could be found and run from where she already works.

The Zapier plugin, listed in the Claude marketplace at claude.com/marketplace/plugins/zapier, addresses this need. Its listing describes the purpose in one sentence: "Discover, enable, and execute Zapier actions directly from your client." That sentence names three steps. She can discover which Zapier actions exist, enable the ones she wants, and then execute them. The phrase that matters to her is "directly from your client," because the listing places all three steps inside the client she is using.